Mei, a developer on a media company's IT team, was handed a ticket: show the account's existing barrier rules from Zoom in an admin page, and add a form that makes a new one. She needs the right calls.

The Zoom Accounts API covers this under the Information Barriers tag, where the rules are called policies. The Accounts reference in the Zoom plugin for Claude, from Anthropic's `knowledge-work-plugins` repository, gives one collection path with two methods:

```
GET  https://api.zoom.us/v2/information_barriers/policies
POST https://api.zoom.us/v2/information_barriers/policies
```

The `GET` lists Information Barrier policies and has the operation ID `InformationBarriersList`. The `POST` creates an Information Barrier policy and has the operation ID `InformationBarriersCreate`. Mei wires the list view to the first and the form to the second. The reference advises checking each operation's API Hub page for exact scopes before implementation.